**The SDK ignores my API key, so `ant` does too, right?**

*I've set the Google Cloud project and workspace flags for Claude Models on Google Cloud (Anthropic managed). My older Anthropic settings are still exported.*

The CLI behaves differently. `ant` can use leftover Anthropic credentials instead of your Google Cloud settings. Before running it, make sure that no API key or authentication token is set, and that neither `--profile` nor `ANTHROPIC_PROFILE` names a configuration profile. Anthropic's five federation variables must be unset as well:

```bash
unset ANTHROPIC_PROFILE \
  ANTHROPIC_FEDERATION_RULE_ID \
  ANTHROPIC_ORGANIZATION_ID \
  ANTHROPIC_SERVICE_ACCOUNT_ID \
  ANTHROPIC_IDENTITY_TOKEN \
  ANTHROPIC_IDENTITY_TOKEN_FILE
```

Any one of these being set is enough to matter. Besides overriding your Google Cloud settings, a leftover value can stop the CLI with an error.